Marisol, an ecology graduate student, wants Claude to crunch bird survey counts on her own Windows laptop. The laptop turns out to be unable to run the virtual machine, the isolated environment where Claude Science runs code by default on a Windows PC.

She can still use the laptop. When a Windows PC can't run the virtual machine, the Claude Science chat offers to run code directly, and she accepts by selecting **Turn on**. The offer needs Claude desktop app version 19.39161 or later. Running directly also requires Windows 11 24H2 or later with the November 2026 update, and an Owner's permission on Team and Enterprise plans.

Before accepting, Marisol should weigh the risk. Her files will be less protected than in the virtual machine, malicious code could reach them, and code can permanently delete files in folders she adds.